For viewing and managing the Conference Room Connector (CRC) configuration of a Zoom sub account, the classic OAuth scope to look at is `crc:master`. Although its description speaks of viewing and managing, only one API is listed with it, the one named Get participant identifier code. The Zoom plugin for Claude (anthropics/knowledge-work-plugins) gives this entry in `classic-scopes.md`, which belongs to its oauth skill.